The RingCentral Chat plugin gives Claude messaging features for RingCentral Team Chat. Under the heading "Messaging & Conversations," its Claude marketplace listing says users can draft messages, send them and reply to them directly from Claude. This applies both to messages in teams and to direct conversations. The plugin is in Beta, so its functionality may evolve with user feedback.